**Readable equations in the editor chat**

Dr. Farah teaches numerical methods and uses Claude Code in VS Code to check derivations next to her simulation code. The formulas in the replies used to arrive as raw backslashes and braces, so she copied them into a separate previewer to read them.

Claude Code 2.1.301 (October 15, 2026) added LaTeX math rendering to Claude's responses in VS Code. It covers both block and inline math:

```
Blocks:  $$   and multi-line \[ … \]
Inline:  $…$  and \(…\)
```

A response that wraps a formula in any of these delimiters is displayed as typeset math in the chat, whether it stands on its own lines or sits inside a sentence. The addition was made for VS Code, so Dr. Farah should ask her questions there to see the rendered equations.